Diego starts his build dashboard from his home folder, and it reports Claude Code configuration that has nothing to do with the repository he cares about. His workaround is changing directory before every launch.

The dashboard calls `resolveSettings()` from the TypeScript Agent SDK with no arguments. This alpha function, whose API may change before stabilization, resolves effective Claude Code settings without spawning the Claude CLI. It accepts a single options object in which all fields are optional. The `options.cwd` field is the directory that project and local settings are resolved relative to, and it defaults to `process.cwd()`, which explains Diego's symptom.

```typescript
import { resolveSettings } from "@anthropic-ai/claude-agent-sdk";

const here = await resolveSettings(); // uses process.cwd()
const repo = await resolveSettings({ cwd: "/path/to/project" });
```

With `cwd` set, project and local settings come from the named directory wherever the dashboard starts.